**Token counting and prompt caching on Claude Platform, side by side**

Developers who send long prompts to the Claude API often meet these two features together. They answer different needs.

| | Token counting | Prompt caching |
| --- | --- | --- |
| Purpose | Estimates a prompt's size before it is sent | Caches prompt prefixes |
| Benefit | Helps keep a prompt inside the model's context window and within usage tier limits | Lowers cost and latency on repeated prompts |
| When it acts | On a call to `/v1/messages/count_tokens` | Only during actual message creation |
| Role of `cache_control` blocks | Allowed in the request, with no caching logic applied | Caching happens when the message is created |

Consider an assistant that begins every request with the same long system prompt. If the question is whether the prompt plus a growing conversation still fits, token counting supplies an `input_tokens` estimate. If the complaint is that the repeated prefix is slow and expensive, prompt caching is the feature to use. One cannot stand in for the other: a counting call never caches a prompt, even when its request carries `cache_control` blocks. Those blocks do not have to be removed before counting.

Using both features together costs nothing extra on the counting side, because token counting has no charge. It is limited by requests per minute according to usage tier. Start allows 5,000 RPM, Build allows 10,000 RPM, and Scale allows 20,000 RPM, with higher limits available by request.

That limit belongs to token counting alone. Message creation, where caching occurs, has its own independent rate limit. An application that counts before every message spends from two separate allowances, and usage of one does not count against the other.